**Q: If we adopt the entry level of Anthropic's Zero Trust guidance for agents now, we can keep that work when we move up a level later, right?**

Yes. Anthropic's guide "Zero Trust for AI Agents" presents its principles across three capability tiers: Foundation, Enterprise and Advanced. Each tier builds on the one before it, so advancing from Foundation to Enterprise means strengthening the controls you already have rather than replacing them. Foundation is the entry point and lays the groundwork for future risk mitigation. Enterprise takes the Foundation controls and adds the depth needed for real-world complexity, and Advanced covers environments where the stakes demand more than most organizations need day to day.